A QA tester asked a backend agent to run a job through Claude Desktop. The wait ended, yet the answer came back blank, and she wonders whether anything happened.

She is using the TypeScript MCP server for Claude Managed Agents (anthropics/claude-quickstarts, `managed-agents/mcp-server-typescript`). Its `wait_for_idle` tool blocks until the agent's turn ends and returns a `status` and a `reply`. An empty `reply` has two explanations: the agent went idle without emitting text, for example by making only tool calls, or `status` is not `"idle"`. Only `"idle"` means the agent ended its turn; `"timeout"`, for instance, means it is still running. She should read `status` first, then call `list_events`, which shows the full log of the session.